# Review of a rollout plan: Claude Desktop to the Enterprise Admin Console

An administrator submitted this order of work:

```text
1. Import the configuration file and click Replace configuration
2. Ask users to sign in
3. Add plugin marketplaces
4. Decide whether to allow Auto mode
```

**Step 2 comes too early.** With automatic import on, Claude Desktop copies users' earlier work on the same device so that it appears under the organization. It does this once per device, the next time the app starts after sign-in. All configuration should be finished first.

**A check is missing after step 1.** A configuration file can switch automatic import on or off. After **Replace configuration**, open **Organization settings > Desktop 3P > Capabilities** and look under **Claude.ai data import** at **Automatically import earlier third-party sessions**. On migrates users' work, off skips the migration, and the default varies by inference provider.

**Step 3 must precede sign-in.** Optional plugins that the organization doesn't offer yet are skipped, so marketplaces go on the **Plugins** page beforehand. Uploaded plugins, saved skills, and scheduled tasks are also skipped when their feature is off, and changing these settings later doesn't migrate what was skipped. If users have designs or slide decks, turn on Design and Slides.

**Step 4 must precede sign-in too.** A scheduled task that was on and arrives on **Auto** starts in that mode at its next scheduled time, and its user isn't asked. To stop this, turn off **Allow Auto mode** (`autoModeEnabled`) on the **Capabilities** page and in any permission policy that turns it on. Doing so disables Auto mode for every session and task.